Starting with 3-5 strategic AI pilots, and working on foundational gaps at the same time, is the recommended path for an organization that totals 16-29 points when it assesses its readiness. The points come from eight dimensions scored from 1 to 6 apiece. In the scoring guide for the readiness matrix of Anthropic's Enterprise AI Transformation Guide, this range is named Moderate Readiness.